# Troubleshooting: a web search agent on the Claude API cannot quote the passage it needs

**Symptom.** An engineer asks an agent what a long protocol specification says about one edge case. The agent has only the web search tool. It finds the right document, but the short snippet in the search result does not contain the relevant paragraph.

**Cause.** A search snippet cannot fully capture long-form content such as specifications, articles and documentation pages. The agent has a tool for discovering pages and none for reading them in full. Anthropic designs its tools to work in combination, and common patterns pair tools for complementary stages of a workflow. Here the second stage is missing.

**Fix.** Add the web fetch tool, which retrieves the complete content of a page. The JSON below shows only the `tools` array:

```json
{
  "tools": [
    { "type": "web_search_20260209", "name": "web_search" },
    { "type": "web_fetch_20260209", "name": "web_fetch" }
  ]
}
```

**What changes.** This pairing is called cite-then-fetch. Web search brings up candidate URLs. Claude inspects the snippets, selects the two or three results that look relevant, and fetches those alone. With the whole page available, Claude can cite the specific passage the engineer asked about.

**Will it fetch every result?** The pattern exists to avoid that. The snippets are used for selection first, so pages are not all fetched upfront.

**If the need grows.** Cite-then-fetch is one of several common starting points on Claude Platform. When the task has further stages, other Anthropic-provided tools can be mixed into the same array.